A programming assistant might hold a summary of the code base in its prompt, revise files over many tool calls, and then chat at length about an uploaded design document. Each step typically means another Claude API call that repeats earlier content. Keeping the summary or relevant code sections in the prompt improves auto-complete and code Q&A. The repeated tool steps perform better, and the long conversation costs less and responds faster, when the application uses prompt caching.